Trimming prompts word by word has become a hobby for the developer of a wedding-speech drafting site, who wants a smaller bill from Claude Opus 4.6 without leaving the Opus family. He assumes that a newer Opus would be priced higher.

The base prices run the other way. Claude Opus 5.6 is the current Opus model and the recommended migration target for the legacy Claude Opus 4.6. Per million tokens (MTok), input falls from $5 to $4 and output from $25 to $20. For 200 million input and 40 million output tokens, that is $2,000 on Claude Opus 4.6 and $1,600 on Claude Opus 5.6.

That comparison holds token counts equal. Claude Opus 4.6 predates the current tokenizer, which fits fewer words into the same number of tokens, so he should measure real speeches on both models. A migration guide covers the move from Claude Opus 4.6.